After posting a message to a Claude Managed Agents session, Go streaming code wants one thing from that call: whether it failed. It collects the agent's answer elsewhere, from agent message events on the stream it opened first. That division explains the shape of the call in the Anthropic Go SDK's beta namespace, where `client.Beta.Sessions.Events.Send` yields a result plus an error, and only the error is kept and checked inline.

```go
if _, err := client.Beta.Sessions.Events.Send(ctx, session.ID, params); err != nil {
    panic(err)
}
for stream.Next() {
    if msg, ok := stream.Current().AsAny().(anthropic.BetaManagedAgentsAgentMessageEvent); ok {
        for _, block := range msg.Content {
            fmt.Print(block.Text)
        }
    }
}
```